Two complaints reach the developer of a plant-care advice app built on the Claude API. Gardeners say the screen sits blank after they ask a question, and her manager says the nightly job that rewrites every care sheet finishes late. She hopes one change will cure both.

Streaming and thinking display settings address the first complaint far more than the second, because they change how long a wait feels more than how long it lasts. They belong to the group of latency levers called request and display settings, alongside caching. That group aims to shorten the wait, or the part of it that anyone sees, without changing what the model can do. A gardener watching the screen benefits from early output. Nobody watches the nightly job, so it needs levers that cut real time, such as fewer calls or fewer output tokens. Either change still needs an eval.